A host, a port, a user, a password and a database are the connection details that a user supplies so Claude Code can reach a CockroachDB cluster. Each goes in its own environment variable:

```
COCKROACHDB_HOST
COCKROACHDB_PORT
COCKROACHDB_USER
COCKROACHDB_PASSWORD
COCKROACHDB_DATABASE
```

The variables are set after running `claude plugin install cockroachdb`, the command that installs the CockroachDB plugin for Claude Code from the Claude plugin marketplace listing's instructions.